**Decision Guide: Is Contextual Retrieval Worth Adding to a RAG Pipeline?**

Contextual retrieval is a technique for making retrieval-augmented generation (RAG) more accurate. Splitting a document into chunks cuts each chunk off from the broader document, and contextual retrieval repairs that by having Claude write a short situating snippet for every chunk before indexing. The questions below help decide whether to adopt it.

**Do your documents match the cases where it helps most?** The technique is most valuable in four situations:

- The sections of a document have complex relationships with one another.
- Chunks refer to concepts that are defined somewhere else in the document.
- Accurate retrieval depends on understanding how the document is structured.
- The material consists of technical documents, reports, or academic papers.

**Can the pipeline absorb extra time and cost?** Contextualizing chunks means making additional API calls to Claude, so both processing time and cost go up. The return is that retrieval accuracy can improve significantly for complex documents where context matters. Weigh that possible gain against the added calls.

**Are the documents larger than Claude's context window?** The context window limits how much text fits into a request, and an oversized source document is a common problem. It does not rule the technique out. Replace the full document with a reduced context built from two parts: a few chunks from the start of the document, which often hold summaries or abstracts, and the chunks that come immediately before the one being contextualized.

A collection of cross-referenced technical reports is therefore a strong candidate even when individual reports are very long, provided the additional API calls are acceptable.